**Message threads and zero data retention**

Message threads, a beta feature of the Claude Messages API (header `message-threads-2026-08-12`), are not eligible for zero data retention (ZDR). Using them does not affect your use of other ZDR eligible features. The API holds a thread, which is a stored conversation, in memory and encrypts it under a server-managed key. It never writes the thread to durable storage, and it deletes the thread no more than 1 hour after its last use.